**Claude Code: login refresh messages that name a full disk**

`Could not refresh your login: the disk that holds the Claude Code config directory (~/.claude by default), or your disk quota on it, is full` is an authentication error in Claude Code. It means the refresh failed for lack of space, either on the disk itself or within the user's quota on that disk. A second version opens with `Failed to refresh OAuth token:` and continues with the same explanation about the disk or quota.